Late on a Friday, an engineer at a ski-resort booking site trims a policy draft down to just the list of Claude workspaces allowed to use the resort's encryption key. A colleague notices that nothing in the draft says which company those workspaces belong to.

The colleague is right to flag it. In Anthropic's customer-managed encryption key (CMEK) setup on AWS, the workspace-limited `AllowAnthropicCMEKCrypto` statement of the AWS KMS key policy checks the organization as well as the workspaces. Its `Condition` block includes this entry:

```json
"StringEquals": {
  "kms:EncryptionContext:anthropic:org_uuid": ["<ORGANIZATION_UUID>"]
}
```

The engineer replaces `<ORGANIZATION_UUID>` with the resort's Anthropic organization ID. The workspace list stays next to it as a separate entry: compartment IDs, which identify the allowed workspaces, go under `kms:EncryptionContext:anthropic:compartment_uuid` with the operator `StringEqualsIfExists`.